Thousands of hours of manual work removed across an entire firm, so that advisors have more time for clients and spend less on routine operational tasks, is what GC Wealth expects from adopting an AI platform for wealth management. The platform is Nevis, which runs on Claude. The statement is a forecast, and it was made by GC Wealth's Executive Vice President, Dave Breslin.